The first segment of a granular OAuth scope string separates Zoom's mail scopes from its events scopes. A scope starting with `zoom_events:`, such as `zoom_events:write:vod_channel`, appears under Zoom Events, including its Tickets and Video On-Demand endpoints. One starting with `email:`, like `email:write:send_msg` or `email:read:draft`, belongs to the Zoom Mail API. Both prefixes are shown in `skills/oauth/references/granular-scopes.md`, the scope reference of the Zoom plugin in Anthropic's knowledge-work-plugins repository.